Every ordinary tool call gets an immediate reply in Anthropic's example Python async tool loop for the Claude Messages API, but the kind of reply depends on speed. Work that takes minutes is launched and acknowledged with `status: "running"`. Work that is quick is done and answered with its final outcome, whether or not slower work is underway. If a slow job has finished in the meantime, its outcome rides along in the message that carries those replies. That added block is a late result, and the slow tool in the example is `run_tests`.